A print-on-demand poster shop found duplicate proofs in its production queue. The developer's fix was to hash all request headers and skip any notification with a known hash, but the duplicates kept coming.

The hash fails because `webhook-timestamp` is re-stamped on each attempt. Claude Managed Agents webhooks offer a stable key instead: the top-level `event.id`, which equals the `webhook-id` header. An endpoint can receive the same event more than once, and every attempt carries that same ID, because it identifies the event rather than the delivery. With the Python SDK and Flask:

```python
event = client.beta.webhooks.unwrap(
    request.get_data(as_text=True),
    headers=dict(request.headers),
)
if event.id in seen_event_ids:
    return "", 204
seen_event_ids.add(event.id)
```

Here `seen_event_ids` is the shop's own set of handled IDs. `unwrap()` verifies the signature and needs the raw request body, since re-serialized JSON changes the bytes and breaks verification.